Yuki, a mobile developer at a large retailer, wants to set up a nightly cloud run of Claude Code like her teammate's. They share an Enterprise plan and the organization's toggle for the feature is on, yet her company assigns access through custom roles and she can't use it.

The thing to check is her role. When an Enterprise organization manages a member's access with custom roles, that member also needs a role that includes the scheduled tasks permission in order to use cloud scheduled tasks in Claude Code (formerly routines, in research preview). Yuki asks an Owner, who can add the permission in a role's **Remote sessions** section at **Organization settings > Roles**. This requirement is in addition to the **Scheduled tasks** toggle at **Organization settings > Capabilities > Remote sessions**, which must stay on.